Playwright, Puppeteer and other Skills are among the available tools that Claude may use to test or visualize a finished claude.ai artifact. Such a check is not a required part of the build, and it is carried out only when needed or when someone asks for it. That is the position of web-artifacts-builder, Anthropic's skill for elaborate HTML artifacts in the anthropics/skills GitHub repository.